Moving a long-running workload from Managed Agents to direct Claude Messages API calls changes one thing about history handling. A Managed Agents session always has its conversation history compacted to fit the context window, with nothing to opt in to. Messages API requests get summarization at a token threshold only when they ask for it. The way to ask is the `compact_20260112` edit, which turns on the beta feature called threshold compaction.